**Q: My Claude Code language server plugin failed because the binary was missing. I've installed it now. Do I have to restart Claude Code?**

That depends on where the binary landed. Once a missing language server binary is installed, Claude Code retries the next time Claude edits a file that the code intelligence plugin handles, so a restart isn't always needed.

The exception concerns `PATH`. If the binary went into a directory that isn't on the `PATH` of the shell you started `claude` from, you must start a new session from a shell whose `PATH` includes that directory. You can check a shell with a command such as `which typescript-language-server`, or `Get-Command typescript-language-server` in PowerShell.